# How to sign users in through your own identity provider in Claude Desktop (3P)

A third-party (3P) deployment of Claude Desktop is one where the organization's managed configuration selects the inference provider. Claude Desktop v2.7032.0 (2026-09-22) added a credential kind that lets users of the gateway and Bedrock providers sign in through the organization's OpenID Connect (OIDC) identity provider.

**1. Choose the credential kind.**

```
inferenceCredentialKind: "external-idp"
```

**2. Configure the identity provider.** Two keys do this, `inferenceIdpOidc` and `inferenceIdpAuthFlow`, and both providers share them. Sign-in runs in the system browser by default. The alternative flow is the operating system's Microsoft Entra broker.

**3. Expect the token on every call.** After sign-in, each inference request carries the user's token as its Bearer credential.

**4. On Bedrock, fill in two more keys.** The token is delivered to a proxy that validates it, which makes `inferenceBedrockBaseUrl` mandatory. This setup also has no model discovery, so the models have to be named in `inferenceModels`.

**5. Decide when to move an existing gateway configuration.** The gateway-only spellings are `inferenceCredentialKind: "interactive"` together with `inferenceGatewayOidc` and `inferenceGatewayOidcAuthFlow`. The same release marked them deprecated, set no end date for them, and left them working. An administrator can therefore switch to `"external-idp"` and the shared keys on a schedule of their own choosing, and a gateway deployment that still uses the older names continues to sign users in.